The prebuilt toolset `agent_toolset_20260401` does not run all of its tools in one place in Claude Managed Agents. In a `cloud` environment, Anthropic runs the tools on the session's container. In a `self_hosted` environment, the developer's worker must supply and run the file and bash tools. Two tools follow their own rule: `web_search` and `web_fetch` always execute on Anthropic's servers, whichever of the two environment types the session uses.